**Any message makes the chat count that day**

One message was enough for a chat to be counted as a conversation on a given day, and it did not matter if that message was tallied under sessions. This is why `chat.distinct_conversation_count` could rise under the session rule of November 20, 2026. The field belongs to `chat_cowork_unified_metrics` in the Claude Enterprise Analytics API's List User Activity endpoint. In the same structure, artifacts could shift between `chat` and `sessions`, and `sessions.distinct_session_count` could climb, although it could drop for some users.